Reaching a Mac's folders and apps from a phone works only while that Mac is awake and running Claude Duet, and apps additionally need it unlocked. Every 18 hours the user confirms their identity on the Mac, and only one Mac works at a time. Team and Enterprise organizations need two things enabled: Computer access and Remote Control, a Claude Code setting that defaults to off. In Claude Duet for Mac, open Settings > This Mac, allow computer use (a beta feature), and turn on "Use this Mac from your other devices."